**How to instrument a product with Product Tracking Skills**

The Product Tracking Skills plugin from the Claude plugin marketplace organizes product analytics instrumentation as a structured lifecycle of slash commands. Six of them carry a product through its first instrumentation, and they run in this order.

1. Begin with `/product-tracking-business-case`. It generates a justification that is ready to put in front of stakeholders.
2. Run `/product-tracking-model-product`. This skill scans your codebase and maps the entities in your product and its value flows.
3. Take stock with `/product-tracking-audit-current-tracking`, which builds an inventory of what is already instrumented.
4. Use `/product-tracking-design-tracking-plan` to get a tracking plan. The plan is opinionated, and it states its deltas explicitly.
5. Call `/product-tracking-generate-implementation-guide` for patterns that are specific to an analytics SDK.
6. Finish with `/product-tracking-implement-tracking`. Its output is typed wrapper functions, identity management and integration code, all ready for your codebase.

The sequence moves from justification, through a model of the product and an audit, to a plan, and only then to code. The two code-oriented skills come after the plan has been designed.

One more command sits outside this initial run. `/product-tracking-instrument-new-feature` is for later, as the product evolves.